**Claude's Cube connection is read-only, isn't it?**

It isn't. The Cube MCP server, available through the Cube Software listing in the Claude marketplace, lets Claude extend a customer's Cube financial model as well as read from it. Under "Extend your model," the listing names three things that can be created: formulas, dimensions and tags. The server's tools include `create_formula`, `create_dimension` and `create_tag`. Dimensions are the categories that organize the model, such as Department, Entity or Product. According to the listing, the user's Cube permissions are enforced on every request, and changes use the same definitions, models and numbers that the finance team already trusts.